**Pricing rows that ran on different models**

Two variants of a Claude application may run on different models and read different amounts from the prompt cache. Multiplying both by one assumed price would misstate what each one costs, partly because cache reads are priced differently from model to model. The sound method works row by row: take the token counts recorded for the row, look at which model the row really used, and apply that model's rates, cache rates included. Cost is thus derived from recorded tokens and the row's actual model, never from a flat rate.